An internal auditor is tracing a valuation and finds a share count typed into a cell with nothing saying where it came from. Another input carries only the note "TODO: add source".

Anthropic's dcf-model skill, in the financial-services GitHub repository, aims to prevent this when Claude builds a discounted cash flow (DCF) model. Claude is told to attach a cell comment at the moment each hardcoded value is created, rather than planning to add comments later, writing a TODO or leaving blue input cells undocumented. Without comments, nobody can verify where data came from, the model fails the requirements of the xlsx skill (which handles its spreadsheet operations), it is not audit-ready, and time is wasted fixing it later. The comment format is "Source: [System/Document], [Date], [Reference], [URL if applicable]", for example "Source: 10-K FY2024 Page 45 Note 12".